The Railway connector, a Claude marketplace integration for working with Railway workspaces, has four feature flag tools: get-feature-flag, set-feature-flag, list-feature-flags, and delete-feature-flag. They account for four of its 16 tools. Managing feature flags is one of the actions that Claude can take through the connector, along with creating new projects, deploying services from connected GitHub repositories, and redeploying services.